A release script for a custom skill on Claude Platform might add a version and then list the skill's versions to confirm the result. Both steps go to one Skills API URL, built from the skill's ID followed by `versions`:

```http
POST /v1/skills/skill_abc123/versions
GET /v1/skills/skill_abc123/versions
```

Adding is the Create Version operation, sent with `POST`, and listing is the List Versions operation, sent with `GET`. The general form of that URL is `/v1/skills/{id}/versions`, the collection of one skill's versions.